A `param.Opt[T]` field in an Anthropic Go SDK request records whether you set it, separately from the value it holds. Most optional primitive fields have this type. Leave one alone and it stays out of the serialized request. Assign it with a constructor such as `anthropic.String(string)` or `anthropic.Int(int64)` and it is sent, including when the value is zero. The struct names here are illustrative:

```go
p := anthropic.ExampleParams{
	ID:    "id_xxx",
	Name:  anthropic.String("..."), // sent
	Point: anthropic.Point{
		X: 0,
		Y: anthropic.Int(0), // sent as 0
	},
}
```